**Q: Sometimes Claude Code shows `PARTIAL view` on a large file and other times the read errors out. What decides which one happens?**

It depends on which default limit the Read tool call went over.

If Claude reads a whole file and it exceeds the token limit for one call, Claude gets the first page plus a `PARTIAL view` notice. The notice states how much of the file came through and how to read more with the `offset` and `limit` parameters.

An error comes back in two cases: the whole file is over 256 KB, or a read that already uses `offset` or `limit` goes over the token limit. That error tells Claude to read a portion with `offset` and `limit`, or to search for specific content with the Grep tool instead.